Roughly 10-20% of Facebook slugs fail to resolve to a numeric page ID, according to the QuickDesign skill. A page that has been renamed, is geo-restricted, or uses a URL handle that isn't obvious can all trigger the failure. The step that fails is a Playwright Ad Library probe run by QuickDesign's BFF backend, and it runs when `quickdesign spy add` receives a Facebook page URL instead of the numeric ID.